A pottery studio's kiln-schedule app serves members with Claude Sonnet 5.6 and free users with Claude Haiku 4.5. Both tiers use thinking, a glaze-lookup tool and prompt caching. When a potter types a follow-up, members keep getting cache hits on the conversation while free users lose them.

The difference lies in how each model treats thinking blocks once user content other than a tool result is added. These models preserve thinking blocks by default, so the cache remains valid:

- Claude Opus 4.5 and later Opus models
- Claude Sonnet 4.6 and later Sonnet models
- Claude Haiku 5.5
- every Claude Fable and Claude Mythos model

On any other model, Claude Haiku 4.5 included, such content invalidates the cache and removes all previous thinking blocks from context. Moving the free tier to Claude Haiku 5.5 would put it among the preserving models.